Side by side in the Claude Console sit two workspaces of a ferry operator. The timetable chatbot writes its safety data to the company's own bucket, while the onboard-menu translator was left on storage that Anthropic runs. A developer assumes that the same people look at flagged activity in both.

They differ. The translator's workspace is on Anthropic-managed storage, so it isn't on Enterprise Frontier Safeguards (EFS, in beta). Automated safety monitoring checks its traffic first, with no person seeing content at that stage. If Anthropic Human Review is on for that workspace, a small, specialized team at Anthropic can then review what the monitoring finds. On Claude Platform the review can be turned off, and a change to it takes up to 2 hours to apply. The timetable chatbot's workspace is on EFS, where Anthropic Human Review is always off.